# Incident review: a blocked host that Claude Tag still reached

**Summary.** In this example, an admin used the Claude Tag API (beta, Claude Enterprise organizations only) to add a block entry for `api.example.com` to a Bundle attached to a Slack workspace. The environment was hosted by Anthropic. Two channels still reached the host.

**Finding 1: a narrower level allowed it.** A Bundle on the first channel held an allow entry for `*.example.com`. The admin had expected the block to win, but a block overrides allow entries and credentials only at its own level. Agent Proxy, which applies domain entries, found only an allow entry at the channel level and let the request through.

**Finding 2: the request never met the entry.** In the second channel, Claude opened a page with its fetch tool. Domain entries act only on traffic through Agent Proxy. Fetched pages, plain HTTP requests and some package installs answer to the environment's network access setting instead.

**Follow-up actions.**

* Review the allow entries of every Bundle, including `*` and `*.example.com`.
* Review the credentials of every Bundle.
* Open each channel's own Bundle in claude.ai, since the API can't read it.
* Check each channel's environment, and use one that doesn't allow the host. That step is required to stop the fetch tool and plain HTTP requests.

**Open item.** One team runs a self-hosted environment. Domain entries apply there only if its sessions send requests through an Agent Proxy, such as a self-hosted Agent Proxy that the team runs, so the admin has to confirm that routing before relying on the block.